**Q: Do the anthropic-sdk-typescript tests hit real endpoints?**

By default they don't. Tests in the anthropic-sdk-typescript repository talk to one of three stand-ins: the mock server, a mocked `fetch`, or recorded fixtures.

Some tests do call a real endpoint, and `packages/google-cloud-sdk/tests/live.test.ts` is one example. These are skipped unless the variable `ANTHROPIC_LIVE=1` is set. An ordinary run of `./scripts/test`, the script that runs vitest at the root and then in each platform package, passes over the live tests when that variable is absent.